"Problem choice and decision trees in science and engineering" (Cell, 2024) describes the problem choice framework that Michael A. Fischbach and Christopher T. Walsh developed. Anthropic's bio-research plugin credits that framework as the basis for its Intuition Pumps skill, the file `01-intuition-pumps.md` that guides scientists through generating and critiquing research ideas with Claude.